# Questions and answers: where fine-grained tool streaming is available

Fine-grained tool streaming is the Claude Platform feature that streams a tool's input without server-side JSON buffering or validation.

**Is it a beta feature?**
No, its status is stable. A beta header, `fine-grained-tool-streaming-2025-05-14`, switches it on for tools that leave `eager_input_streaming` unset, but the per-tool `eager_input_streaming` field takes the place of that header.

**How is it enabled?**
Give each user-defined tool that needs it `eager_input_streaming` with the value `true`, and turn on streaming for the request.

**Which platforms offer it?**
It is stable on the Claude API, Microsoft Foundry, Claude Platform on AWS, Amazon Bedrock including bedrock-runtime, and Claude Models on Google Cloud in both the Anthropic managed and Google managed forms.

**What about zero data retention?**
The feature is eligible for zero data retention (ZDR). Covered Models are subject to restrictions.

**Which Haiku and Sonnet models work?**
For Haiku, `claude-haiku-5-5` and `claude-haiku-4-5-20251001`. For Sonnet, `claude-sonnet-4-6`, `claude-sonnet-5`, `claude-sonnet-5-5` and `claude-sonnet-5-6`.

**Which Opus models work?**
Seven are supported: `claude-opus-4-5-20251101`, `claude-opus-4-6`, `claude-opus-4-7`, `claude-opus-4-8`, `claude-opus-5`, `claude-opus-5-5` and `claude-opus-5-6`.

**Are Fable and Mythos models included?**
Yes. The Fable models are `claude-fable-5`, `claude-fable-5-1` and `claude-fable-5-2`. The Mythos models are `claude-mythos-preview`, `claude-mythos-5`, `claude-mythos-5-1` and `claude-mythos-5-2`.